**Q: Tool choice set to `any` so the model always calls something. OK on Claude Sonnet 5.6?**

No. That is forced tool use, meaning a tool choice of `any` or `tool`, and it returns errors on Claude Sonnet 5.6. The accepted values are `auto` and `none`, and a request using either of the forcing values can come back with a 400 error.

This is a migration change for Messages API code written for any of these models:

- Claude Sonnet 5
- Claude Sonnet 4.6, Claude Sonnet 4.5 and Claude Sonnet 4
- Claude Haiku 5.5 and Claude Haiku 4.5

Search your code for both `any` and `tool` as tool choice values before changing the model ID to `claude-sonnet-5-6`, and replace each with an alternative to forced tool use.